**Before and After Claude at YMCA South Australia**

YMCA South Australia, a nonprofit using Claude for Nonprofits, reported these results in its Claude customer case study.

| Work | Before | With Claude |
|---|---|---|
| Operational reports | A full day | Less than 30 minutes |
| Branded template production | 2–3 hours | 20 minutes |
| Marketing content for a fitness studio launch | Normally weeks | Within days |
| HTML/CSS development, email template coding, integration troubleshooting | Contracted developers | Handled internally |

The faster operational reports include cross-site benchmarking, trend analysis and recommended actions, and they free site managers to spend the time on programs and community relationships.

The studio row refers to one launch at a recreation centre, for which Claude produced email sequences, social media content, a marketing plan with competitor analysis, and website copy. The material needed minimal revision.

Two further results were given as savings rather than as paired durations. Key users saved 10–15 hours per week across analysis, document production and communications; the figure applies to key users, not to all staff. Content creation for tender submissions, the proposals YMCA South Australia writes to win and retain government contracts, showed 20–30% time savings along with measurable improvements in submission quality. According to the case study, the submissions now reflect a depth of research, financial modeling and stakeholder alignment that would be difficult to achieve manually in the available timeframes.